To see the name, runtime class and node of every sandbox pod in one listing, an operator of self-hosted Claude Managed Agents on Kubernetes can ask `kubectl` for custom columns. After running a session so that a sandbox starts, use:

```bash
kubectl -n cma get pods -l anthropic.com/role=sandbox \
  -o custom-columns=NAME:.metadata.name,RUNTIME:.spec.runtimeClassName,NODE:.spec.nodeName
```

The `-n cma` flag sets the namespace. The `-l` flag narrows the list to sandbox pods through their label, `anthropic.com/role=sandbox`.